**I'm new to this and putting together a presentation for a farm-to-table restaurant. A friend mentioned the Botanical Garden theme in Anthropic's theme-factory skill. What kind of content is it actually meant for?**

Your project fits it. The theme-factory skill, found in Anthropic's anthropics/skills GitHub repository, lists five uses under "Best Used For" in its Botanical Garden theme: garden centers, food presentations, farm-to-table content, botanical brands and natural products. A deck for a farm-to-table restaurant matches two of those, since it is both a food presentation and farm-to-table content. The theme is described as fresh and organic, with vibrant garden-inspired colors for lively presentations, and its palette consists of Fern Green, Marigold, Terracotta and Cream.